**Repairing a broken policy file on the default branch**

Open a new GitHub pull request from a branch of the same repository, and read **Policy files in this change** to see whether the corrected copy loads. Expect its **Claude Approvals** check to fail, as on every pull request, whether in observe mode or enforced. If the branch requires the check, ask someone able to bypass branch rules to merge. This applies to the root file (**Default branch policy file cannot be used**, **Default branch policy file must be version 1**, **Default branch policy file is too large**) and a directory's file (**A policy file cannot be used**).